**Worked example: Claude Code and the test infrastructure behind Skyline**

Skyline, the MacCoss Lab's open source protein analysis software, depends on nightly testing and on a large set of tutorial screenshots. Three pieces of work by principal developer Brendan MacLean and his lab show how Claude Code was applied to that infrastructure. Two of them involve an MCP server, an integration built where Claude needs access to real data.

**Case 1: a module nobody was extending.**
*Problem:* The nightly test management module, coded in Java within the LabKey Server scientific data web portal, had received no new features from MacLean for three years, since he lost the developer who maintained it.
*Step taken first:* A skilled LabKey developer produced setup documentation using Claude Code.
*Result:* In less than a day, MacLean added long-wanted features and reworked the page layout with CSS.

**Case 2: making image changes visible.**
*Scale:* Skyline has 2,000+ tutorial images.
*Work done:* Screenshot reproduction became fully automated and nearly 100% reproducible. Claude Code was used to add diff-only views and pixel change amplification.
*Integration:* An MCP server that Claude wrote in C# allows Claude to "see" the diffs.

**Case 3: a morning report.**
*Output:* Claude Code generates a summary email each morning, and it reaches MacLean's inbox before he sits down to work. It covers test failures, exceptions and open support threads pulled from the nightly test infrastructure.
*Integration:* Claude wrote this MCP server in Python. It draws from three separate relational data streams on a LabKey Server, team email, and code with release tags on GitHub.

Claude wrote both servers, in different languages: C# for the screenshot diffs and Python for the daily summary.